Code that accumulates streamed text from the Messages API needs changes before it can build a Claude Managed Agents live preview. A check for `content_block_delta` will not match, since the preview's delta type is `content_delta`. Per-block start and stop events never arrive, nor does a stop event for the previewed `agent.message`. The preview consists of one `event_start` and then `event_delta` events. The difference is deliberate, and this format belongs to the beta feature called event deltas.